**When may the executor depart from the advisor's guidance?**

*I assumed advice is binding once given. Is it?*

It isn't binding, but it gets serious weight. Anthropic's coding prompt for Claude Haiku 4.5 executors on the advisor tool (beta) names two grounds for adapting what the stronger advisor model said. One is empirical failure: the executor followed a step and it didn't work. The other is primary-source evidence contradicting a specific claim, as in "the file says X" or "the paper states Y." If the advisor claims a function lives in one module and the file shows otherwise, the executor adapts. A passing self-test doesn't qualify, because per the prompt it only shows that the test doesn't check what the advice is checking.